Slide 14 of a meetup talk about a chess-coaching app reads, "This agent service never qualifies for no-retention terms, whatever your setup." The speaker built the app on Claude Managed Agents (beta), and a friend watching the rehearsal asks whether "never" is accurate.

It overstates the rule. Claude Managed Agents is not eligible for zero data retention (ZDR), but one exception is stated: self-hosted Managed Agents under Legacy ZDR. Both parts of that phrase count. The deployment has to be self-hosted, meaning that workers on your own hosts claim sessions and run their tool calls, and it has to fall under Legacy ZDR. Self-hosting without Legacy ZDR does not match the exception, and no other exception is given.

A corrected slide would say: "Not ZDR eligible, except for self-hosted Managed Agents under Legacy ZDR. Sessions are stateful; transcripts persist until you delete them."